**Where the Claude Code config directory lives**

By default, Claude Code's config directory is `~/.claude`, located in the user's home directory. Error messages reflect this with the phrase `(~/.claude by default)`, as in the message about a login refresh failing on a full disk. The words "by default" are there because the location can be overridden, and the override is setting the `CLAUDE_CONFIG_DIR` variable.